Mei edits the HTML templates for a sign-up form and has been handed a short list of fields that agents should not see while sharing the screen with a visitor. She would like to flag each one directly in the markup.

The Zoom Cobrowse SDK's privacy masking, which hides sensitive information from agents, can be applied to a single element with the attribute `data-cobrowse-mask="true"`. The Cobrowse SDK features reference in the partner-built Zoom plugin (Anthropic's knowledge-work-plugins repository) demonstrates the attribute on three kinds of element: a text input for an SSN, a password input and a `div`.

```html
<!-- Add data attribute to sensitive fields -->
<input type="text" data-cobrowse-mask="true" placeholder="SSN" />
<input type="password" data-cobrowse-mask="true" />
<div data-cobrowse-mask="true">Sensitive content</div>
```

Mei adds the same attribute to every element on her list.